**Q: I like to start a long job in Claude Code and walk away. Can Claude ping my phone?**

It can, provided two things are switched on. Claude Code 2.1.110 (April 15, 2026) added a push notification tool that lets Claude send mobile push notifications. The first requirement is Remote Control, the feature that works with mobile and web clients. The second is the config option named "Push when Claude decides".

Both must be enabled, so turning on only one of them is not enough. If no notifications arrive, check each of the two, then run `claude --version` to confirm that you have 2.1.110 or later.